The MCP Apps example servers run as local servers in Claude Desktop. That makes them unsuitable for testing app tools, entry points, and embedded websites, the three MCP App capabilities that need a connector backed by a remote server. A developer tests those with their own MCP server, added to Claude as a custom connector. If that server runs on the developer's machine, it is first exposed through a tunnel.